Lucía, a systems administrator at a design agency, pulls a week of uploads to Claude projects and finds no Microsoft Purview label information on many of them. She starts drafting a note saying that the feature must be switched off.

The data doesn't support that note. On the `claude_project_document_uploaded` activity in the Compliance API feed (`GET /v1/compliance/activities`), `purview_sensitivity_labels` reports the Purview sensitivity labels of the file that a document's text was extracted from. The field is null or absent when no answer was recorded. One possible cause is that Anthropic had not enabled the field for the organization. Another is that the document was saved from text alone, without its file. An absent value therefore does not show that the field was off.

Lucía files these records under "no answer recorded". She doesn't call them unlabeled either, since only `found` with an empty `labels` means that no label was found.